**Switch and restart** is a prompt that Claude Desktop shows to a user who belongs to two kinds of Claude organization: one that manages its desktop settings in the Enterprise Admin Console, and one that doesn't use the console. The app opens in the organization without the console and offers **Switch and restart** or **Not now**. Choosing **Not now** dismisses the prompt, and the app doesn't ask again on that device. The user can still make the switch afterward from the account menu.